**Choosing how to update the email-agent database schema**

Someone who needs to apply an SQL migration file to the email database of the email-agent demo, found in the anthropics/claude-agent-sdk-demos repository, has three routes. For a single manual shell command, there is the SQLite CLI, `sqlite3`. To run a short script from the command line without saving it to a file, there is Bun with `bun run -e`. Running the migration from code is done programmatically in TypeScript, where `db.exec(migration)` executes the SQL read from disk.